Kofi leads a team whose recipe assistant runs on the Claude API. His home-made counter lumps all tokens together, so he can't say how much is fresh prompt text, how much is Claude's answers, and how much earlier material gets reused.

The Messages Usage API, an endpoint of the Claude Usage & Cost Admin API at `usage_report/messages`, separates these into four key metrics. `uncached_input_tokens` counts new input tokens, such as prompts and system messages. `output_tokens` counts Claude's responses. `cache_creation` covers tokens cached for reuse, and `cache_read_input_tokens` counts previously cached tokens that were reused.

With an Admin API key from the Claude Console, Kofi can fetch these figures and chart each one on its own line. A rising `output_tokens` points to more response text, while `cache_read_input_tokens` shows how much cached input his assistant actually reuses.